The toolset was declared correctly, the old computer use header was gone, and requests still failed with a 400 error. The developer's product is an agent that fills in a warehouse's desktop inventory program and also calls a custom note-taking tool. He had just moved it to Claude Haiku 5.5 with `computer_toolset_20260801`.

A second header was the leftover. His client still sent `fine-grained-tool-streaming-2025-05-14`, the beta header for fine-grained tool streaming. A request to Claude Haiku 5.5 that carries this header alongside a toolset entry returns a 400 error.

He removes the header and marks tools individually instead. Each user-defined tool that needs fine-grained streaming, here the note-taking tool, gets:

```json
"eager_input_streaming": true
```

The `{"type": "computer_toolset_20260801"}` entry stays in `tools`, and user-defined tools that don't need this streaming go without the setting.